On Windows, a folder on a mapped network drive keeps a scheduled task out of a Claude Desktop on third-party (3P) import, leaving two options: an administrator's copy of the data, or setting the task up anew. For any other location, copying the folder, trusting it, and repeating the import comes first, with recreation as the last resort. These steps apply to a Code scheduled task that didn't arrive on the new device.